Three or four NDAs reach Felipe, a legal assistant at an architecture firm, on a normal day. For each one he starts fresh with Claude and attaches the firm's playbook and template again. Twice he has forgotten one of the files and had to redo the check.

Claude Cowork removes the repeated setup if Felipe saves his working folder as a project. He first places the standard mutual NDA template and the NDA playbook in one folder on his machine, clicks **+ Add folder** in the Claude desktop app, and selects it. Then he saves it as a project. The playbook and template are loaded once, and every inbound NDA runs against the same project knowledge. Claude reads from the folder and writes each triage card back to it.